**Auto mode and response redaction in Claude Desktop on 3P**

Auto mode, the mode that new Code sessions in Claude Desktop on third-party (3P) start in by default, changes how an agent returns its result. The agent passes its final response back as a tool input, whether it runs in the foreground or the background. In the OpenTelemetry export, the `toolDetails` category of `otlpContentCapture` captures tool inputs, so listing it puts the response, whole or in part, in the `tool_result` event for that call. Setting `OTEL_LOG_ASSISTANT_RESPONSES` to `0`, which redacts model response text, doesn't remove it from that event.